**Edit access to a document is edit access to its label (Inference hooks)**

Changing or removing a Microsoft Purview (MIP) label takes nothing more than the ability to edit the file, since the label is merely text stored in it. That matters to an AI security server, the HTTPS service that returns allow or deny verdicts for Inference hooks in Claude Enterprise organizations. With file checks (beta) on, the label information it receives for an upload is the file's statement about itself. Anthropic delivers that statement in the `sensitivity_labels` object of the file frame, the request sent for the upload.